The dsar-response skill in Anthropic's privacy-legal plugin sorts citations drawn from model knowledge into three tiers. `[settled]` marks stable, well-known statutory and regulatory references such as GDPR Art. 33, CCPA § 1798.100 and FTC Act § 5; these are still verified before filing, at lower priority. `[verify]` covers specific implementing regulations, agency guidance, case holdings, thresholds, effective dates and post-2023 amendments. `[verify-pinpoint]` applies to pinpoint citations such as subsection letters, volume/page numbers and paragraph numbers, which carry the highest fabrication risk and should always be verified against a primary source.